Wain Kellum, the CEO of Canto, made it one of his key themes that everyone's job description has changed, and that people who didn't evolve wouldn't be competitive in the workforce of the future. He told Anthropic that, after Canto made Claude available company-wide, he scheduled time with employees who showed high usage and worked with them to articulate the specific benefit of what they had built. Wins with a great ROI or a better outcome were showcased and celebrated company-wide.